Before moving a production chatbot off Claude Haiku 4.5, look at whether its code alters earlier turns. That habit caused no check to fire on Claude Haiku 4.5, but it can break requests once Claude Haiku 5.5 is the target. The model change is not the culprit, because reasoning written by Claude Haiku 4.5 carries into Claude Haiku 5.5. The difference is a Claude API test that only the newer of the two models runs: the preserved-thinking prefix check, which looks for edits ahead of each replayed `thinking` block.